**Building a session timeline from Managed Agents webhooks. I stamp each row with the `webhook-timestamp` header, and a retried delivery showed up later than it should have. Wrong clock?**

Yes, for a timeline of what happened it is the wrong clock. Each Claude Managed Agents webhook delivery has two separate times. The `webhook-timestamp` header records when that particular delivery attempt was made, so for a retry it reflects the retry. The `created_at` field in the JSON body, such as `"2026-03-18T14:05:22Z"`, records when the event itself occurred, for example the moment a session went idle.

Stamp your timeline rows with `created_at`. Keep `webhook-timestamp` for questions about delivery, such as when Anthropic tried to reach your endpoint.